**How Claude learns the arguments of a channel's `reply` tool in Claude Code**

To answer over a two-way Claude Code channel (an MCP server, research preview), Claude needs the tool's name and arguments. For a `reply` tool that takes a target conversation and a message, these can be the required strings `chat_id` and `text`, declared in an `inputSchema` whose type is `object`. Claude obtains this definition at startup from the handler registered with `ListToolsRequestSchema`. In this TypeScript, `mcp` is the channel's `Server` instance:

```ts
const replyTool = {
  name: 'reply',
  description: 'Send a message back over this channel',
  inputSchema: {
    type: 'object',
    properties: {
      chat_id: { type: 'string', description: 'The conversation to reply in' },
      text: { type: 'string', description: 'The message to send' },
    },
    required: ['chat_id', 'text'],
  },
}
mcp.setRequestHandler(ListToolsRequestSchema, async () => ({ tools: [replyTool] }))
```